**I assumed all the Claude Tag settings were strings or booleans. Are any of them nested?**

Two are objects. `guest_policy` accepts a guest policy object and determines what Claude does while a Slack guest is in the channel. The value that applies when no level sets it shows the form: `{"type": "restrict"}`. `reply_mode` accepts a reply mode object and determines how Claude takes part in the channel.

SDK spellings vary by language. Java and PHP use `guestPolicy` and `replyMode`, while C# and Go use `GuestPolicy` and `ReplyMode`. Of the other four settings, `enabled` is a boolean, `instructions` is text, `model` is a model ID or model line, and `environment_id` is an ID. All six belong to the Claude Tag API, a beta for Claude Enterprise organizations only.